After a merger, Sofia in corporate communications suspects that two teams describe the company in contradictory ways. She needs to see where the materials disagree and what remains undecided before anyone writes new rules.

The discovery report from `/brand-voice:discover-brand`, a command in Tribe AI's Brand Voice plugin for Claude Cowork, is structured around four things: sources, brand elements, conflicts and open questions. It is presented once the search of her connected platforms finishes, and the conflicts and open questions are the parts that address her concern.

The command then tells Claude to offer four next steps: generate guidelines, resolve open questions, save the report, or expand the search. Sofia could settle the open questions first, or widen the search if the listed sources look thin. Nothing is saved until she explicitly approves.